**Unknown value `claude_projects` in my enum**

*What produces it, and can I model it as one row per thread?*

In the Claude Enterprise Compliance API, a remote session with `product_surface` `claude_projects` belongs to a project in the new projects experience. The project's conversation and each of its threads run as one or more remote sessions, so a strict one-to-one schema won't hold.

Three fields are predictable on these sessions: `claude_project_id` holds the project's ID, `user` identifies the project's owner, and `agent_id` is `null`. A thread running on a user's machine can additionally be returned by the local session endpoints (`/v1/compliance/apps/sessions/local`), and neither record has a field pointing to the other.